On the Message Batches API, the `output-300k-2026-03-24` beta header lifts the output limit to 300k tokens for nine models:

| Family | Supported models |
| :-- | :-- |
| Opus | Claude Opus 5.5, Claude Opus 5, Claude Opus 4.8, Claude Opus 4.7, Claude Opus 4.6 |
| Sonnet | Claude Sonnet 5.5, Claude Sonnet 5, Claude Sonnet 4.6 |
| Haiku | Claude Haiku 5.5 |

The 300k figure applies to batch requests that carry the header. It is separate from a model's max output on the synchronous Messages API, which is 128K tokens for Claude Opus 5 and Claude Haiku 5.5.